**I always start Tumblr posts with a vague idea and end up rambling. Does the Tumblr Posts Skills plugin for Claude have something for planning before I write?**

It does. The skill for this is tumblr-blog-post-brief, one of the 14 Agent Skills in Tumblr Posts Skills - Automations.app, a plugin listed in the Claude marketplace. As the listing describes it, the skill plans a Tumblr-specific post around one audience, creative purpose, blog identity, format, community context and evidence. Put as questions, the brief settles who the post is for, what it is meant to do creatively, which blog's identity it carries, what form it takes, what community it sits within and what evidence supports it.